A developer maintains her team's instructions for Claude in a public GitHub project and wants her company's Claude Tag setup to pull from it. When she tries to register it, she can't select the repository.

A Claude Tag skills repository must be a private or internal GitHub repository. A public one can't be selected when registering the marketplace, so she has to fork it into a private repository first.

The layout matters too. The repository follows the Claude Code plugin marketplace format: a `.claude-plugin/marketplace.json` file at the root lists each plugin, and each plugin has its own folder. A plugin bundles one or more skills, which are instructions that teach Claude how to use a tool or follow a process.